Overnight, a Python script triages server logs for a game hosting company. It uses the Claude Python SDK's `tool_runner` to let Claude call log-reading tools again and again. Tool output piles up in the conversation, so the engineer started writing a function that pauses now and then to condense the history.

The SDK already has this. On November 24, 2025, Anthropic added client-side compaction to the Python and TypeScript SDKs. It automatically manages conversation context through summarization when using `tool_runner`, which removes the need for the home-made condensing step.

The feature was tied to those two SDK languages and to `tool_runner`. The triage script meets both conditions. A different option, the compaction API, does the summarization server-side; it launched in beta on February 5, 2026 and was available on Claude Opus 4.6.